On a tutoring site, an agent generates worksheets for each student request. The developer wants a results page that shows only the files belonging to one request, and he was about to keep his own table matching uploads and outputs to jobs.

If each request runs as its own Claude Managed Agents session (one run of an agent), the Files API can answer by session. In the TypeScript SDK, `client.beta.files.list` takes `scope_id`, set to the session's ID, together with the beta flag `managed-agents-2026-04-01` in `betas`. The files arrive in the result's `data` array.

```typescript
const files = await client.beta.files.list({
  scope_id: session.id,
  betas: ["managed-agents-2026-04-01"],
});
for (const f of files.data) {
  console.log(f.id, f.filename, f.downloadable);
}
```

The list covers files associated with that session: what the agent wrote to `/mnt/session/outputs/`, and also the files that the developer mounted as input.